`Not confirmed: <name> may still get it` and `Timed out partway: <name> probably didn't get it` are results that Claude Code can return for a cross-session message, meaning a message sent from one Claude Code session to another. Neither gives a definite answer about delivery: the first says that `<name>` may still receive the message, and the second says that it probably did not. In both cases, check the receiving session for the message before you ask Claude to send it again.